**Worked Example: Telling a Product Owner the Eval Is Too Noisy**

An engineer is asked to raise the accuracy of a Claude-powered invoice classifier by hill-climbing, that is, by editing the app and rerunning a fixed eval in rounds. The figures here are illustrative.

The run manifest lists an aggregate baseline score. The engineer does not quote it, because a manifest aggregate cannot be trusted alone. She recomputes the figure from the per-instance values in `results.jsonl`, as she does for any headline number she reports, and gets 88.

Next she assembles three numbers:

| Quantity | How it is obtained | Value |
|---|---|---|
| Noise floor | Half-width of the paired-difference confidence interval on accuracy, at the baseline's actual cases × reps | 5 points |
| Headroom | Ceiling (100) minus baseline (88) | 12 points |
| Smallest improvement worth acting on | Asked of the product owner | 2 points |

The noise floor has to be compared with both of the others. Against headroom it passes, since 5 is below 12. Had the baseline been 97, headroom would be 3, and no change of any quality could have demonstrated a real in-scope win.

Against the owner's threshold it fails: 5 exceeds 2, so a gain the owner would act on could not be told apart from noise. She raises this now instead of after five rounds and offers three options: run more reps per case, add cases, or move to a finer-grained metric. The owner picks more reps. She reruns the baseline and recomputes the noise floor at the new n × R before starting.